**Custom request headers at a glance**

**Custom request headers** are static headers that Claude Enterprise Inference hooks add to every verdict request, so that the AI security server (the service answering allow or deny) can authenticate the caller.

* Maximum count: 16.
* Values: printable ASCII only.
* Storage: values are encrypted and never shown again, and only the names are displayed after saving.
* Edits: saving any change to the headers requires re-entering every value.